A hobbyist programmer has cloned Anthropic's email demo onto her laptop and wants to know where the assistant is told which helper should take on a given mail task. The answer is a project file in the GitHub repository anthropics/claude-agent-sdk-demos, at `email-agent/agent/CLAUDE.MD`, titled "Email Agent Subagent Selection Guide".

The file helps the demo's agent select the appropriate subagent, meaning a specialized helper agent, for email-related tasks. A guide is useful here because each subagent is specialized for specific types of operations and follows its own workflow. To see how the choice is made, she opens that file and reads its overview, the list of available subagents, the output formatting guidelines and the best practices. The email-agent demo is an email client powered by Claude and the Claude Code SDK, and Anthropic intends it for local development only, not for production or use at scale.